`ant apply --dry-run` is the preview form of the `ant` CLI command (version 1.30.0 or later) that syncs Claude API resources with files. It prints the detailed plan and then exits without changing anything. For a resource that doesn't exist yet, the detailed plan shows its fields. For one that would be updated, it shows a field-by-field diff. Answering `d` at the interactive prompt `Apply these changes? (y)es / (n)o / (d)etails` displays the same details.

```bash
ant apply --dry-run
```